**How Claude decides when to call an MCP tool**

Claude chooses when to use a function offered by an MCP server by reading text that the server's developer wrote about that function. The function is called a tool, and the text is the tool's `description`. With the MCP TypeScript SDK in JavaScript, it is set in the second argument of `registerTool`, as Claude's quickstart does for its dice tool (schema and handler shortened):

```js
server.registerTool(
  'roll_dice',
  {
    title: 'Roll dice',
    description: 'Roll `count` dice with `sides` sides each. Returns each roll and the total.',
    inputSchema: {...},
  },
  async ({ sides, count }) => {...},
);
```